An app built on NextAuth.js v4 or `openid-client` v5 may expect RS256 and reject the ES256 ID tokens that Anthropic issues by default for the Sign in with Claude beta. One setting fixes both libraries. In NextAuth.js v4, go to the provider's `client` option, and in `openid-client` v5, go to the client's metadata. There, give `id_token_signed_response_alg` the value `ES256`.